**I assumed the Hostinger Connector plugin for Claude Code was only for pushing websites live. Is that all it covers?**

No, its scope is wider than website deployment. The Hostinger Connector listing in the Claude marketplace names eight Hostinger service areas that the plugin can deploy, manage and monitor: Websites, Domains & DNS, Ecommerce, Email, Email Marketing, WordPress, Subscriptions & Payments, and VPS. Websites are therefore one area among several. Through the same plugin, Claude can also work with domains and their DNS records, online stores, mailboxes, email marketing contacts, WordPress sites, subscriptions and orders, and VPS servers.